**Extending an agent research desk, by goal**

For production-grade handling of analyst dispatches, replace the in-process watcher with webhooks. Where filings analysis has to stay within your own network, use self-hosted environments. To reach internal data, connect MCP servers with vault credentials, or give the head agent additional tools. Richer grading comes from outcomes (declared definitions of done, checked by a grader) that use file-based rubrics. These four directions are listed under "Where to go from here" in Anthropic's Research Desk workshop for Claude Managed Agents.